**Q: When Anthropic quotes a dollar cost per task on SWE-bench Pro, is that just total tokens multiplied by the input and output price? I assumed caching was ignored.**

Prompt caching is built into those numbers. On its subset of SWE-bench Pro, a software engineering benchmark, Anthropic prices costs the way a customer's organization is metered. For each request, the prior prompt counts as a cache read, and the new tokens count as a 5-minute cache write. The token counts come from the runs' own usage records, and the pricing was checked against a customer ledger.

One exception applies. For Claude Fable 5.2, the same metering was applied to each attempt's token totals instead of each separate request, so its costs are estimates.